Once each connect token and setup token has been revoked, one irreversible action remains in claude.ai for the Owner (Owner or Primary Owner) who is helping remove an MCP tunnel in Claude Enterprise. It cuts off every cluster and host of the tunnel and cannot be undone afterward. To perform it, the Owner stays on the tunnel's page, opens the three-dot menu at the top of that page rather than a token's menu, and chooses **Archive**.